A printed CA fingerprint ties one install of a Claude Enterprise MCP tunnel to one entry in the **Certificates** list on the tunnel's page, showing which certificate authority (CA) belongs to that install. Print it on every install before any CA is revoked. The timing matters because revocation is immediate: any install that still uses the revoked CA starts failing requests at once. On a release before 3.0.0, the fingerprint comes from your Anthropic account team instead.